**How Claude Code finds the authorization server for a remote MCP server**

A developer who builds a custom remote MCP (Model Context Protocol) server can have it return a `WWW-Authenticate` header that points to its authorization server, and Claude Code then applies the automatic OAuth discovery used for every other remote server. By default that discovery has a fixed order. Claude Code begins at `/.well-known/oauth-protected-resource` and falls back to `/.well-known/oauth-authorization-server`. The first path holds Protected Resource Metadata as defined in RFC 9728, and the second holds authorization server metadata as defined in RFC 8414.